The lifetime of `next_page` is one list result. This pagination value, returned by the beta Safety Cases API in Anthropic's Compliance API and sent back as `page`, is for reading the remaining pages of the list that produced it. Don't save it for the next polling run. If it arrives with filters or an order that differ, the API refuses it with a 400 error. What a job stores between runs is the largest `updated_at` it has read, which it sends as `updated_at[gte]`.